**Q: `openshell policy update ... --wait` timed out with exit code 124 on a sandbox from the claude-quickstarts `openshell/` demo. Did my change get lost?**

No, the change is saved. The message `Timeout waiting for policy version N to load` appears because the sandbox is stopped. In this demo a session's NVIDIA OpenShell sandbox is stopped from about 60s after the agent's last turn, and it is restarted for the session's next message. The updated policy loads at that next start.

The demo's runbook advises leaving `--wait` off unless a worker is up, meaning the `ant beta:worker run` process that runs inside the sandbox while a session is being served.